**Workato customers: Claude in finance and HR**

Workato's customers include finance and HR teams that have connected Claude to their business systems. Anthropic's case study reports that finance teams validate invoice data and move approved transactions into their ERP, saving hours of manual data entry. HR departments manage routine requests like PTO approvals, onboarding steps and employee data lookups. Both uses run through Workato's connections between Claude and enterprise applications.